**Q: Surely the ip-legal portfolio skill will still calculate a renewal date for a country it doesn't have built in?**

It won't. When an asset sits in a jurisdiction that the portfolio skill in claude-for-legal's ip-legal plugin doesn't cover, the maintenance mechanic is captured in the `custom_rules` block of the register, `portfolio.yaml`. That block starts out empty:

```yaml
custom_rules:   # non-built-in jurisdictions captured manually
  []
```

The report then surfaces those assets as `agent_managed`. Their status is confirmed with the foreign associate, because the skill says not to compute a date it doesn't understand. Running `/ip-legal:portfolio --add` captures the custom rule when you enter such an asset.